**Can I download a plugin version that members aren't getting because of its scan?**

*One of our Claude Enterprise plugin versions is withheld from members after content scanning. I figured the download would be blocked as well. And is the zip modified in some way, or could I upload it again?*

The download is not blocked. The Plugins API endpoint `GET /v1/organizations/plugins/{plugin_id}/versions/{version}/content` hands back the archive regardless of the content-scan result, which lets you inspect withheld versions.

Nothing is rewritten either: you receive the archive exactly as stored. If the plugin is organization-owned and sits in a `manual` marketplace, you can upload that same file unchanged as a new version with `POST /v1/organizations/plugins/{plugin_id}/versions`. It must still satisfy the upload requirements currently in force. Downloading takes `read:plugins`, and uploading takes `write:plugins`.